Members of an organization can be connected to a custom connector in Claude, a remote MCP server added by URL, without each of them performing a sign-in. The setup for this happens once the connector has been added, and it is possible only if the **Add custom connector** dialog presents the choice. That choice is named **Auto-connect**, and it is listed among the ways people can connect to the server.